The growth-pulse skill in Anthropic's small-business plugin tells Claude to always check whether a revenue trend survives removing the top mover, the product that changed the most. Its gotchas file explains that "Revenue up 12%" reads as broad health, yet if one SKU (a single product item) accounts for all of it while the other nine are flat or down, the business is more fragile than the headline suggests.